**I'm new to Zoom webhooks. Do I have to write code to set up a subscription, or can I just click through something?**

You can click through it. The webhook subscriptions reference in the partner-built Zoom plugin, part of Anthropic's knowledge-work-plugins repository, describes two ways to configure Zoom event subscriptions. The first is the Zoom Marketplace portal at marketplace.zoom.us, and it is the method the plugin recommends for setup. The second is the Webhook Subscriptions API, which is there for programmatic management, meaning your own code creates, reads and updates the subscription through the `/webhooks/options` path. Either way, you supply an endpoint URL and choose the events that Zoom should send to it.